**Q: Can't I just keep adding customers as test users and skip publishing my Sign in with Claude app?**

That stops working quickly, because the **Test users** list holds up to 10 people. Publishing is how an OAuth app for Sign in with Claude (beta) reaches the public. You submit it from the Claude Console after testing, Anthropic reviews it, and once it's approved any Claude user can sign in.

Four cases depart from the standard process, so check whether one applies before you submit:

- The app also offers Linked billing.
- Only members of your organization sign in.
- Anthropic invoices your organization.
- Your default workspace is in the EU, where the Console can't send an app for review and you contact Anthropic support.